To tidy up finished helper agents, a developer of a recipe-catalog app wrote a routine that always stops each helper, waits, and only then puts it away. Many of those helpers are merely waiting on a tool approval that nobody needs anymore.

For these, the stop step is unnecessary. In a Claude Managed Agents (beta) multiagent session, each agent has a thread, its own event stream, and a thread must be idle before it can be archived. The `requires_action` state, where a thread is parked on a pending tool call, counts as idle, so such a thread can be archived straight away. Only a thread that is running needs a `user.interrupt` with its `session_thread_id` beforehand.

One exception applies: a thread that belongs to a dynamic workflow run cannot be archived while that run is open.